**Do the AWS clients switch to bearer tokens too?**

The move from `X-Api-Key` to `Authorization: Bearer` in the Anthropic SDKs for Claude API version `2026-10-21` reaches the AWS clients as well as the standard ones. It covers a key set in code and a key read from `ANTHROPIC_AWS_API_KEY`. Affected are Ruby's `Anthropic::AWSClient`, PHP's `Anthropic\Aws\Client`, Go's `aws.ClientConfig`, Python's `AnthropicAWS`, TypeScript's `@anthropic-ai/aws-sdk`, and C#'s `AwsClientOptions`. For C#, the change arrives with the `Anthropic.Aws` release that depends on v13 of `Anthropic`. One AWS client had been sending its `apiKey` as a bearer token before the change: Java's `AwsBackend` builder.